**I've installed a few Claude plugins before, and I assumed Ask Vazen is just a connection to Vazen's server with nothing else bundled. Have I got that right?**

Not quite, because the Ask Vazen plugin for Claude includes two components. The first is the connection you expected: a connector named Vazen, which connects to `mcp.vazen.com`. The second is a skill named `present-retail-data`, which sets how retail figures are presented in an answer. Both appear under "What's included" on the plugin's page in the Claude marketplace, where Ask Vazen is described as conversational analytics on a user's Vazen shelf, sales and shopper data.